OAuth, API keys sent in a custom header, bearer tokens and truly public tools are among the cases to weigh when deciding how to authenticate to an external MCP service. Picking a documented mechanism, or reviewing one already picked, while keeping secrets unexposed is the task of `mcp-auth-method-selection`, a skill that Automations.app ships in the Claude marketplace plugin MCP Connections - Automations.app.